Whether Claude Code costs come back per person or per API key depends on the grouping dimension. Use `actor` for users and `api_key_id` for keys, keeping the product filter on Claude Code in either case:

```text
products[]=claude_code&group_by[]=actor
products[]=claude_code&group_by[]=api_key_id
```

Either query string is sent to the cost endpoint of the Usage and Cost Analytics API. That API is in beta, and it is the one that new usage and cost integrations on Claude Platform should use.